The Zoom UI Toolkit, a low-code prebuilt UI for the Video SDK, still needs a Video SDK JWT (JSON Web Token). This is the first check in the UI Toolkit runbook of the partner-built Zoom plugin for Claude, found in the anthropics/knowledge-work-plugins repository. The runbook says to generate the JWT server-side only and warns never to expose the SDK secret client-side.